**The two shapes of `rubric`**

`rubric` accepts either of two object shapes in a Claude Managed Agents (beta) `user.define_outcome` event, the event that sets a goal for a session. With `type` set to `"text"`, the criteria are written inline in `content`. With `type` set to `"file"`, a `file_id` points to the file that holds them.

```json
{ "type": "text", "content": "Every sheet has a header row." }
```

```json
{ "type": "file", "file_id": "file_01..." }
```

The field cannot be omitted, because `rubric` is required.